**I'm migrating a hand-written Go event loop for Claude Managed Agents over to the session tool runner. Which parts of the loop stay and which go?**

Keep the `ask` branch and drop the code that executes the custom tool. The runner from `client.Beta.Sessions.Events.NewToolRunner` runs allowed calls and sends their results, but it sends no confirmations, so your loop still decides on paused calls:

```go
current := stream.Current()
if current.EvaluatedPermission == anthropic.BetaManagedAgentsAgentEvaluatedPermissionAsk {
    result := anthropic.BetaManagedAgentsUserToolConfirmationEventParamsResultDeny
    if approve(current) { // your own check; deny when unattended
        result = anthropic.BetaManagedAgentsUserToolConfirmationEventParamsResultAllow
    }
    if _, err := client.Beta.Sessions.Events.Send(ctx, session.ID, anthropic.BetaSessionEventSendParams{
        Events: []anthropic.BetaManagedAgentsEventParamsUnion{{
            OfUserToolConfirmation: &anthropic.BetaManagedAgentsUserToolConfirmationEventParams{
                ToolUseID: current.ID,
                Result:    result,
            },
        }},
    }); err != nil {
        panic(err)
    }
}
```

Displaying the agent's messages also stays in your loop. Upgrade to the latest Anthropic Go SDK first, because an older runner can run a denied call.